A developer of a recipe-adaptation assistant on Claude is about to improve it against an eval. Out of habit she plans three separate groups of cases, though she has only 60 and wonders whether the bookkeeping pays off.

The Claude API eval hill-climbing workflow ties the split to the number of cases: pick the lightest structure that gives a held-out number you can trust. Held-out means scored on cases never read by the analyzer, which studies transcripts to propose changes.

- **Default:** train and test. The analyzer reads train, and test supplies the headline.
- **Small set, or a cross-case metric such as ranking:** no split. Score everything, use repetitions to tighten noise, and label scores as directional.
- **Large set (~150+ cases):** optionally add a validation slice to pick the winner, holding test until the end.

Her 60 cases fall well below the large-set range, so a validation slice is unnecessary.